**All our scheduled jobs go through Message Batches. Can the morning cache pre-warm go there too?**

No. The Claude API rejects `max_tokens: 0` inside a Message Batches request with an `invalid_request_error`. A pre-warm, meaning a zero-output request that writes the prompt cache before users arrive, has to be sent outside a batch. In the Python SDK that is an ordinary `client.messages.create` call with `max_tokens=0` and `cache_control` on the last block shared with your real requests.

Time it for the start of your scheduled window, because the cache TTL still applies: 5 minutes by default, or an hour with `ttl: "1h"`. Pre-warming is meant for traffic where first-request latency is visible to users, such as chat or voice, and not for background jobs.